**Editing shared artifacts in place and seeing who has access**

When a user has been given edit access to a shared artifact, the guidance in Claude Code 2.1.275 has Claude update that artifact in place rather than publish a separate copy. Results from publishing or reading a page also report who is able to open it and which options the owner's Share menu offers. The emoji favicon formerly requested on a first publish was replaced by a one-word tab icon. All three changes were made to Claude Code's Artifact tool.